While preparing a rollout for a research institute, Sofia turned on the Vertex AI API in her Google Cloud project and assumed every Claude model was then ready. For Claude Desktop on 3P with Google Cloud's Agent Platform (formerly Vertex AI), there is a further step for each model.

She opens Model Garden in the Google Cloud console (https://console.cloud.google.com/vertex-ai/model-garden), locates the Claude models that she intends to deploy, and clicks **Enable** on each one.

Region matters here. Model availability varies by region, so the models must be enabled in the same region that she will set as `inferenceVertexRegion` in the Claude Desktop on 3P configuration. Before fixing that value, Sofia checks that the models her researchers want are available in the region she has in mind, and enables them there.